A load-testing assistant hammers a staging site for ten minutes and collects latency figures along the way. Not every batch of figures should trigger a request to Claude, but none should be lost.

The developer extended Anthropic's sample Python loop for async tools on the Claude Messages API with progress updates, meaning output sent while a call is still running. When `add_results`, the function that writes tool results into `messages`, skips an update, the loop should keep that update's output and send no request.

Timing matters too. Make the skip decision only after `add_response` has run. While the loop holds a wait call (leaves Claude's `wait` call unanswered until something arrives), Claude's response isn't stored yet. `last_results`, which tracks the results in the last message while no response follows it, therefore still has the results from before that response.